During long video walkthroughs, a moving company's Claude API agent builds up a room-by-room inventory. The developer wants one extra rule applied when the session is summarized on the server: always note fragile items. She plans to send only that sentence.

Compaction, the server-side edit that summarizes a conversation and continues from the summary, accepts a custom `instructions` string. That string replaces the default summarization prompt; it is not added to it. A lone sentence about fragile items would become the entire summarization prompt, with nothing asking for the rest of the task's state.

Her text has to keep the task-critical state that the default would have kept. For this agent, that means asking for the rooms already covered, the item list so far, the moving date, what remains to be surveyed, and the fragile-item notes, all in the same `instructions` string.